PR Steward is one of Anthropic's Claude Ship agents, alongside Code Review and Claude Approvals. Its part is to work on a team's open GitHub pull requests: it pushes commits that address review feedback and attempts to fix failing checks and resolve merge conflicts. PR Steward is in public beta and needs a Claude organization on a Team or Enterprise plan.